A hotel front-desk automation runs its own agent loop instead of the SDK's tool runner. When one desktop action in a turn fails, the developer skips the rest and answers each with an improvised message, "skipped". The driver subclasses `BetaAbstractComputerToolset20260801`, the beta computer use class in the Claude TypeScript SDK, and the model is `claude-opus-5-6`.

The wording should match what the tool runner sends. After a failed computer call, the runner answers that turn's later computer calls with:

```
Not executed: an earlier computer action in this turn failed.
```

A hand-written loop, in TypeScript or Python, should answer the skipped computer calls with that exact text. Skipped browser calls get a different text, so this string shouldn't be reused for them.